`anthropic.Anthropic()` creates the Python SDK client, and passing `thinking` to `client.messages.create` turns off Claude's up-front reasoning for a short task. This example labels a support ticket with Claude Haiku 5.5 and prints only text blocks. On Claude Sonnet 5.5, swap in `model="claude-sonnet-5-5"` and `thinking={"type": "between_tools"}`.

```python
client = anthropic.Anthropic()

prompt = (
    "Classify this support ticket as billing, bug, or feature "
    "request. Reply with the label only: The export button crashes the app."
)

response = client.messages.create(
    model="claude-haiku-5-5",
    max_tokens=1024,
    thinking={"type": "disabled"},
    messages=[{"role": "user", "content": prompt}],
)

for block in response.content:
    if block.type == "text":
        print(block.text)
```